**Shipping hooks and MCP servers alongside a plugin subagent in Claude Code**

A plugin author who wants hooks or MCP servers to accompany a subagent can't rely on the agent file's frontmatter. Claude Code disregards `hooks` and `mcpServers` there when the agent is loaded from a plugin. The configuration has to live at the plugin level, which means it is active for as long as the plugin is enabled and isn't confined to the subagent. Hooks go in the plugin's `hooks/hooks.json`, and MCP servers go in its `.mcp.json`.